**Q: I'm pretty new to Zoom's SDK. If I follow the Zoom plugin's flow for putting meetings into my Electron app, do I have to turn on whiteboard and webinar support before anything works?**

You don't. The partner-built Zoom plugin for Claude treats those as optional in its Electron Meeting Embed flow. It names raw data, webinar and whiteboard as advanced Meeting SDK modules that are enabled as needed. They also come later in the sequence, at step four of five, once the app has joined or started the meeting and bound its controllers. An Electron app that needs only whiteboard, for example, would enable that module at this point and leave the other two off.